The Enter that sends a prompt in Claude Code can't double as an answer to certain pop-up offers, starting with version 2.1.251. Those offers hold off while text is being typed and appear only after it has been sent or cleared. The ones covered by this change are the auto-mode default offer and the plugin/LSP install suggestions.